Anthropic lets its human analysts query all security-critical logs in natural language, according to the company's Cybersecurity Lead, Michael Moore. Each investigation can also be audited for exactly what Claude examined. Moore describes this practice in his December 18, 2026 article "Seven security projects for defenders to start now," as part of the project on building observability that agents can use.